Before removing a function, you can have Claude Code assess the consequences with `what would break if I deleted the retryWithBackoff helper?`. To size up a feature in advance, ask `which files would I need to touch to add a dark mode toggle to settings?`. For background on why a file looks the way it does, ask Claude Code to look through that file's commit history and summarize how it evolved and why. The prompt library titles these "Check what breaks before you delete", "Scope a change before you start" and "Trace how code evolved".